On Monday, a developer at a bike-share company cleared the old station-rollout channel from Claude. On Tuesday, someone mentioned Claude there and got a reply that showed no recollection of the project.

This follows from how removal works in Claude Tag, whose API is in beta for Claude Enterprise organizations only. A removed channel has no settings of its own, so it inherits whether Claude is on, such as from its Slack workspace. Removal leaves that inherited value untouched.

With an inherited value of on, as here, Claude answers on its next mention. That mention sets the channel up again with a new ID, no settings of its own, and none of the deleted memory, which is what Claude had kept about the channel between sessions. With an inherited value of off, Claude would have stayed off.